**The hand-over**

The hand-over of a measured latency-optimization search for a Claude API workload sets the two results, their ties and the baseline (the current setup) side by side. The comparison covers seconds at the chosen percentile, the second wait if there is one (an additional latency measure under a limit), quality, cost per task and the number of full eval passes. Under each result sits every kept change's share, the movement seen when it alone was removed. If the search ended before a change was removed, its own measured ratio appears instead, labeled as such.